**Questions from a newly created Claude API organization**

*Did we choose our usage tier when we signed up?*
No. Claude API limits are defined by usage tier, and Anthropic places each organization on a tier automatically, based on its usage history and account standing. An organization can move to a higher tier over time as it uses the API.

*Our limits are lower than the published standard limits. Is something misconfigured?*
Probably not. New organizations, and organizations with limited usage history, may start in the Evaluation tier, where limits sit below the standard ones while account history is established. These starting limits are part of how Anthropic prevents fraud and abuse. They increase automatically as the organization builds usage history.

*Where can we confirm which tier we are on?*
The Rate limits page of the Claude Console, at `platform.claude.com/spending/rate-limits`, shows the organization's tier and its current limits. There is one exception to reading the tier there. On Claude Platform on AWS and on Claude Models on Google Cloud (Anthropic managed), the page displays **Custom tier** for every organization, whatever its usage tier is.

*Once we know our numbers, can we count on that throughput being available?*
The numbers are ceilings. Both spend limits and rate limits describe the maximum usage allowed, and they are not guaranteed minimums. Their purpose is to reduce unintentional overspend and to keep resources fairly distributed among users.

*Does each developer on our team get a separate tier?*
Limits are set at the organization level, so the tier shown in the Console describes the organization as a whole.